A public health figure returned through Claude can arrive with its provenance, its caveats and a link that opens the corresponding chart. One plugin's Claude marketplace listing makes this claim in these words: "Every level, trend, rank, and correlation is computed server-side with full provenance, caveats, and a deep link to the matching pophive.org chart." That listing belongs to PopHIVE, which offers Yale School of Public Health surveillance data for US states and counties.